**Worked example: making a law firm spend review run monthly in Claude Cowork**

A legal operations manager has refined an outside counsel review in Claude Cowork until the results look right. Because the Microsoft 365 connector is added, the variance table, which lists matters drifting against budget, arrives as Excel, and the talking points arrive as Word, ready for the partner conversation. She wants both files waiting before each partner review instead of being built the night before.

She begins by telling Claude her variance thresholds and her talking-point format. Next she turns the work into her own skill, which will run with her guidelines and format from then on:

```
Make what we've done in this task so far into a skill called /counsel-spend-review.
```

She reviews the skill and saves it, a step that is needed if Claude hasn't already saved it.

Scheduling comes next. She could open **Scheduled** in the sidebar, but she asks Claude directly to cover every firm on her panel of outside counsel:

```
Set up a scheduled task for the 1st of each month at 8am: run /counsel-spend-review for every firm on the panel and write the variance table and talking points to a subfolder named for the firm.
```

One condition applies because her working folder is on her own computer. For the scheduled task to access it, she leaves the computer on and awake, with the Claude desktop app open, when the task runs.